Clio appears in the README of Claude for Law School Clinics, Anthropic's `legal-clinic` plugin in the claude-for-legal repository, as an optional future integration. The README states that 120+ law schools use Clio for case management. The plugin starts with file upload instead. A Clio connector, if added, would let two commands pull case data directly: `/client-intake`, which runs structured intake, and `/status`, which produces case summaries.